How did each ad platform do this period compared with the one before? Claude users with Windsor.ai's plugin, Windsor.ai for Paid Media, can get that comparison broken down by platform on spend, on conversions, on cost per conversion and on return on ad spend (ROAS). The command for it is `/compare-channels`.